**Questions and answers: Admin API keys for Claude Enterprise**

*Which credential do the management APIs expect in a Claude Enterprise organization?*
An Enterprise Admin API key. It is what the Admin API and the Compliance API take there, along with each remaining API on the Enterprise Admin API key scopes page.

*A colleague asked for a "Compliance Access Key" and an "Analytics API key". What are those?*
Both are Enterprise Admin API keys named after their scopes, which are the permissions a key carries. The first holds Compliance API scopes exclusively. The second holds `read:analytics` and nothing more.

*Where do I make one for my own organization?*
In claude.ai, choose **API** under **Organization settings** to reach the API settings page at https://claude.ai/admin-settings/api-access. In the **Keys** section, click **Create key**, enter a name, select the scopes and click **Create**. Selecting `delete:compliance_user_data` adds a final click on **Confirm and create key**.

*Can one key report usage and cost for a whole parent organization?*
Yes, if the parent uses Centralized Management and has one or more organizations on the Claude Enterprise plan. A parent organization owner or admin goes to the API keys page of admin.claude.com, under **Identity and access**, clicks **Create key**, names it and selects the `read:analytics` scope.

*My parent-level key is replacing one with `read:org_audit`. What do I select?*
Under Centralized Management, choose `read:compliance_activities`, `read:compliance_user_data`, `read:compliance_org_data` and `read:rbac_groups`. Reading members, invites or custom roles additionally takes a `read:members` key created in each organization.